A cost model that includes a 10 percent premium for regional or multi-region endpoints describes Amazon Bedrock and Claude Models on Google Cloud (Google managed), where that premium over global endpoints begins with the Claude 4.5 models. When the same workload is priced for direct calls to Anthropic, the geography line needs a different reference: data residency pricing, which covers the residency options of the first-party Claude API. By default, that API is global.